# How to archive a session thread in Claude Managed Agents (Python)

Claude Managed Agents is in beta (beta header `managed-agents-2026-04-01`). In a multiagent session, each agent works in its own session thread, and a session can hold at most 25 child threads at a time. Idle threads keep counting toward that limit until they are archived. Archiving is optional: do it when a thread has completed its work and you want its place back.

**Step 1. Check that the thread is idle.** The archive call succeeds only on an `idle` thread. A thread that has stopped on `requires_action`, meaning it waits on your client, counts as idle and needs no preparation.

**Step 2. Archive it.** With the Python SDK:

```python
archived = client.beta.sessions.threads.archive(thread.id, session_id=session.id)
print(archived.status, archived.archived_at)
```

**Step 3. If the thread is running, interrupt it first.** Send a `user.interrupt` event that names the thread, then archive:

```python
client.beta.sessions.events.send(
    session.id,
    events=[{"type": "user.interrupt", "session_thread_id": thread.id}],
)
archived = client.beta.sessions.threads.archive(thread.id, session_id=session.id)
print(archived.status, archived.archived_at)
```

**What archiving ends.** Being archived is one of the reasons a thread terminates. The event `session.thread_status_terminated` reports that a thread has terminated and accepts no further input, so archive only threads you will not need to continue. The same event also covers other endings, such as an unrecoverable error, or an advisor thread whose consultation is over.

**Threads to leave alone.** A workflow run is the server's execution of a program that the primary thread's agent writes, and it creates threads of its own. The server archives those itself. Your client has no need to archive them, and cannot do so while the run is open.